**CLI sign-in and Workload Identity Federation**

Signing in with `ant`, Anthropic's command-line tool, is the recommended way to authenticate to the Claude API for local development. The command is:

```bash
ant auth login
```

Workload Identity Federation is the option to set up instead when code runs in CI or on a server with an identity provider. The recommendation therefore depends on where the code runs: a developer's local environment points to the CLI, and those CI or server environments point to federation.